Prompt caching is a Claude Platform feature that caches prompt prefixes in order to reduce cost and latency. It is related to context editing, the beta feature that selectively clears content such as old tool results or thinking blocks from conversation history. Context editing interacts with the prompt cache, so a developer who uses both should learn how the two work together.